Noor watches her team's token spend and keeps Claude Code at `medium` effort. She'd like Claude to orchestrate larger tasks but fears that enabling it will push reasoning up to a costlier level.

In Claude Code v2.1.284 or later, ultracode, the setting that has Claude orchestrate dynamic workflows for substantive tasks, is independent of the effort level. Turning it on or off with `/effort` or the `ultracode` setting leaves the level unchanged. Picking a level in the `/effort` slider or `/model` picker leaves ultracode as it was. If `CLAUDE_CODE_EFFORT_LEVEL` or an effort cap sets the session's level, ultracode stays on at that level.

Noor should run `/effort ultracode` and skip the launch flag, because `--effort ultracode` also sets the level to `xhigh`.